Keep-alive requests, sent with `max_tokens: 1` to refresh the Claude API's 5-minute prompt cache, pay off on some models and not on others. Anthropic compared them with the 1-hour cache duration in a triage job with 5% and 10% of turns paused. On Claude Opus 5.5 they cost 8% to 18% less, or about 10% to 15% less once between-session noise is removed. On Claude Opus 5 no difference was measurable at either share. For Claude Opus 5 and Claude Sonnet 5, the 1-hour duration is the setting to use.